Each hook folder in the `claude-code/hooks/` directory of the anthropics/claude-code-playground repository holds three things. First come the hook script or scripts. Second is the `settings.json` snippet that registers the hook with Claude Code. Third is a README built on the repository's template, `_template/README.md`, which explains what the hook does, why its authors wrote it and what to watch out for.